Kenji is building a dashboard for an agency's Claude Code usage and plans to invent his own labels so that he can slice cloud activity by session and by organization. He has started drafting a naming scheme.

He can drop it. By default, the OpenTelemetry metrics and events from a Claude Code cloud session carry the standard attributes, labels shared by all metrics and events. They include `session.id`, `ccr.session.id`, and `organization.id`, so filtering by session or organization needs no extra configuration.

`session.id` is Claude Code's own session ID, `ccr.session.id` is the cloud session identifier, and `organization.id` is the organization's UUID, included when available. The two session attributes are controlled by `OTEL_METRICS_INCLUDE_SESSION_ID`, which defaults to true. When Kenji wants one row per cloud session, he groups on `ccr.session.id` rather than `session.id`.